A ride-sharing company named its Claude Enterprise MCP tunnel install `dispatch-tunnel` and deploys it with Kustomize. During a compromise, the engineer finds command sets for Helm and Docker Compose only, all mentioning `mcp-tunnel`, and isn't sure what to type.

A few defaults govern the compromise commands unless a step says otherwise. Helm commands use `values.yaml` and the name `mcp-tunnel`. Docker Compose commands run in the install's deployment directory. An install with a different name uses that name wherever `mcp-tunnel` appears, in all its steps and commands. Argo CD and `kubectl apply` installs, Kustomize included, follow the Helm instructions wherever none exist for their own tool.

The engineer therefore takes the Helm commands and substitutes the name. The pod listing becomes:

```bash
kubectl -n dispatch-tunnel get pods
```

Tool-specific exceptions still hold: with `kubectl apply`, the `helm uninstall` line is left out.